Suppose a machine's MDM policy or managed settings file permits `"anthropic"` and `"bedrock"`, while server-managed settings permit `"bedrock"` and `"vertex"`. A Claude Code session there may use only `"bedrock"`, the one provider found on both lists. The server-side list removed an option and could not add one, because the machine's own list stays in force. If nothing is set on the machine and the list arrives only from the server, it affects just those sessions that fetch server-managed settings. This is how `allowedProviders` combines, in Claude Code v2.1.285 or later.